**Q: Earnings Reviewer plugin for Claude: six skills, plus one other piece listed apart from them. Correct?**

Yes. The Claude marketplace listing for Earnings Reviewer shows six skills under "What's included": audit-xls, earnings-analysis, earnings-preview, model-update, morning-note and xlsx-author. In a separate group, it shows one more component, named earnings-reviewer, which shares its name with the plugin. Each of the six skills covers a particular task, such as auditing a spreadsheet, updating a financial model or drafting a morning meeting note. The earnings-reviewer component is described as processing an earnings event end to end, from the call transcript and filings through to the post-earnings note.